**Five misconceptions about eval scores for Claude API applications**

*"The eval passed its audit, so it can rank my two prompts."* Clean tasks, harness, metrics and grading are necessary but not sufficient. The eval must also have the resolution to detect a difference as small as the one that matters for the decision.

*"Reducing noise means writing more cases."* New cases are the second lever by cost. The cheapest is more reps, meaning repeated runs of the existing cases, and a paired design stretches them further. Both knobs control the same noise, so they are planned together when the set is sized.

*"A sudden leap in the score means that the change worked."* It may be an arithmetic slip. Reading a sum as a mean, or a per-rep figure as a per-case one, creates breakthroughs that never happened.

*"The worst-scoring cases improved after my edit, so the edit helped."* Cases picked for a low baseline score tend to score higher on a second run through chance alone, an effect called regression to the mean. In a hillclimb (repeated rounds of changing and re-scoring) with a train/test split, it shows up as a healthy gain on train while the held-out cases don't move.

*"The agent scores about the same with or without its instruction file, so the eval is nicely stable."* If the plan is to tune that file, this result is bad news. A score that hardly responds to switching a tool, memory store or instruction file on and off shows that the eval isn't measuring the lever that the hillclimb intends to pull.